**One of our workspace rate limits vanished over the weekend. What should I look for to find out which one and who removed it?**

Look for a `platform_workspace_rate_limit_deleted` activity, which the Claude Compliance API returns from `GET /v1/compliance/activities` when a workspace rate limit is deleted. Three string fields pin down the limit: `limiter_type` gives the type of rate limiter, `model_group` gives the model group the limit applied to, and `workspace_id` gives the workspace. The `actor` field shows who deleted it, and the optional `created_at` field dates the record. The deletion object has no `value` field; the numeric value appears on `platform_workspace_rate_limit_updated` activities instead.